**Q: Command to launch the MCP Inspector?**

Activate your project's Python environment first; the exact activation command varies, so check the project's README. Then pass your server file to `mcp dev`:

```bash
mcp dev mcp_server.py
```

Here `mcp_server.py` is the file that holds your MCP server, so substitute your own file name if it differs. The MCP Inspector is the browser-based debugging tool included with the Python MCP SDK, and this one command starts a development server and prints a local URL where you can open it. Note that `mcp dev` now brings up version 2 of the inspector, which requires Node.js 22.19 or later.